Telling colleagues to consult the brand guidelines leaves them to work out what changed. A more specific message lists the updates, such as leading with implementation speed against a competitor ("3 weeks vs. their 3 months"), points to where the revised document is pinned, and invites questions. Naming the changes makes the message Direct, the numbered differentiators make it Data-driven, and the casual, helpful tone makes it Approachable. That rewrite, set at a fictional company, is the internal Slack message example in the brand-voice-enforcement skill of the Brand Voice plugin from Tribe AI.